**Q: I figured the best time to bring in AI is when I have no idea what I want from a piece. Am I wrong?**

Claude Academy's AI Fluency for Creative Work course treats that habit as a pitfall. It identifies reaching for AI without knowing what you want as the immediate pitfall of AI use in creative practice, in contrast to the two long-term ones, convergence and skill atrophy. The course's approach to Delegation, meaning the decision about what work to give AI, begins with Problem Awareness: get clear on the problem you are actually solving, and pick up a tool only after that.